Years ago, a developer on a ski-resort trail-report tool added `AWS_REGION` to his shell profile for unrelated Amazon work. Now that he has installed Anthropic's command-line tool, he worries that it will quietly send his Claude calls through AWS.

It won't on that variable alone. The `ant` CLI (1.42.0 or later) selects Claude Platform on AWS only when it gets one of three signals:

- the AWS workspace ID, through `ANTHROPIC_AWS_WORKSPACE_ID` or `--aws-workspace-id`
- the `--aws-region` flag
- an AWS API key, through `ANTHROPIC_AWS_API_KEY` or `--aws-api-key-stdin`

The flag and the variable differ here: passing `--aws-region` selects AWS, while `AWS_REGION` by itself does not. If he later wants AWS, he keeps the region variable, adds the workspace ID, clears higher-ranked credentials such as `ANTHROPIC_API_KEY`, and checks the result with `ant auth status`.